`allow_unauthenticated = true` is the fallback for the Cloud Run invoker IAM check in the Claude Gateway Terraform example of anthropics/claude-code. It grants `run.invoker` to `allUsers`, which is fine on a normal org. Orgs under Domain Restricted Sharing (DRS) reject `allUsers`, so the variable is set to `false` there; a load balancer does not bypass the IAM check. When org policy blocks both this option and the preferred `invoker_iam_disabled = true`, the example directs users to the GKE track.